The inventory-planner skill in Anthropic's Small Business plugin defines fallbacks for several missing fields. With no item name, it uses the SKU and says the name is missing. With no unit cost, it reports units only for that item and says why. An item with no vendor is grouped as "vendor unknown" and Claude asks. Without a pack size or MOQ (minimum order quantity), quantities are rounded to whole units with a note that it was not applied. Unit price is optional, though useful for overstock cash and margin context.